`third_bridge_content_query` is the only tool named on the Claude marketplace listing for the Third Bridge plugin. The Tools part of that listing has a single entry and shows no others. The plugin that the tool belongs to lets users query Third Bridge's Library of expert content and data for financial and business analysis.